**Six tools in the Morningstar connector for Claude, correct? What are the exact names?**

Correct, there are six. The Morningstar connector's listing in the Claude marketplace gives them in this order:

- `morningstar-id-lookup-tool`
- `morningstar-data-tool`
- `morningstar-analyst-research-tool`
- `morningstar-articles-tool`
- `morningstar-screener-tool`
- `morningstar-fund-holdings-tool`

Each name starts with `morningstar-` and ends with `-tool`, and every word is lowercase and joined by hyphens. What differs is the middle part: `id-lookup`, `data`, `analyst-research`, `articles`, `screener` and `fund-holdings`. Note the plurals in `articles` and `holdings`, which are easy to drop when typing the names from memory.